Transcripts of earnings calls and company press releases are classed as untrusted, so an agent that reads them is kept apart from the agents that reach data connectors or write files. That separation is made in three tiers: `transcript-reader` handles the documents, `model-updater`/Orchestrator holds the FactSet and Daloopa connectors, and `note-writer` holds write access. This is the isolation scheme of the Earnings Reviewer managed-agent template in Anthropic's `anthropics/financial-services` GitHub repository.